The single-cell-rna-qc skill, part of Anthropic's bio-research plugin, spells out mitochondrial, ribosomal and hemoglobin gene patterns for mouse and human in its scverse quality control guidelines. For any other species, the guidelines tell the user to adjust the gene name patterns in the script so that they match the organism's gene nomenclature. They point to two places for finding the correct prefixes: Ensembl, or the user's reference annotation.